**`npx assistant-ui@latest add` in the Claude Managed Agents assistant-ui quickstart**

The assistant-ui `add` command is how the copy-in components (assistant-ui files copied into the app's tree) reached the assistant-ui × Claude Managed Agents quickstart in anthropics/claude-quickstarts. The quickstart's NOTICE.md gives it in abbreviated form, with the trailing dots as written there:

```
npx assistant-ui@latest add thread thread-list ...
```

This is the same route that any assistant-ui app takes. NOTICE.md says to use the command for regenerating or extending the components, instead of treating them as the quickstart's source.